**Our code-mode scripts call the same MCP tool in a loop, and prompting the user on every iteration would be unbearable. Is there a way around that?**

Yes: categorical approval. In MCP programmatic tool calling, where the model's script runs in a sandbox and the host brokers its tool calls, a host may ask once for a grant such as "allow `ticketing_createIssue` for this script run" and skip the per-iteration prompts.

The checking doesn't go away, though. The broker must still evaluate every call against the grant. A grant for `ticketing_createIssue` during one run doesn't extend to other tools that the script calls, since approving a script never gives blanket approval for everything it does at runtime.